Moving work between a spreadsheet, a slide deck, a document, and an email thread normally means jumping from app to app and explaining the background each time. For people on a paid Claude plan who sign in with their Claude account directly, Claude removes that repetition by reading in one Microsoft 365 app and editing in another during the same conversation. This coordination across the Excel, PowerPoint, Word, and Outlook add-ins is the Claude for Microsoft 365 capability known as working across apps, or cross-app mode.